**How to Draft the Serious Adverse Event Reporting Part of a Protocol**

These steps apply to Section 8.3.6 of the FDA clinical protocol template in Anthropic's clinical-trial-protocol skill. The skill's README states that its protocols are preliminary and do not constitute FDA or Institutional Review Board approval.

1. **State the procedures and timeframes.** Describe how serious adverse events (SAEs) are reported and when. Section 8.3.5 asks for the same description for adverse events.
2. **Name the form and the recipient.** Generally, an event goes on an SAE form to the Data Coordinating Center (DCC), if the study has one, when the principal investigator or a Sub-investigator considers it serious or when it meets the SAE definition in Section 8.3.2.
3. **Check the oversight body's requirements.** A study overseen by a Data and Safety Monitoring Board (DSMB) or another independent body, such as a safety monitoring committee or independent safety monitor, may be required to send expedited notification. The requirement may cover all SAEs or only those thought to be related to the study intervention.
4. **Choose one example text.** The template supplies one for drug or biologic protocols and an alternative for device protocols, and either can be customized. The drug or biologic version commits the study to following each SAE until satisfactory resolution, or until the site investigator deems it chronic or the participant is stable. It also says that supporting documentation requested by the DCC or sponsor should be provided as soon as possible.
5. **Put further detail in a manual of procedures (MOP) or standard operating procedure (SOP).** Include a description and flow chart of when events reach oversight and regulatory groups, the staff responsible for completing and signing off on reports, and the people who receive notification.